**The `Authorization` header in a Get project document content request**

`Authorization` is the header that carries the credential in the curl example for Get project document content, the Claude API's Compliance API endpoint for retrieving one project document. Its value is the word `Bearer` followed by the compliance API key, which the example reads from the variable `$ANTHROPIC_COMPLIANCE_API_KEY`.

```bash
curl https://api.anthropic.com/v1/compliance/apps/projects/documents/$DOCUMENT_ID \
    -H 'anthropic-version: 2026-10-21' \
    -H "Authorization: Bearer $ANTHROPIC_COMPLIANCE_API_KEY"
```